**Self-test: which skills does the session announce?**

In Claude Managed Agents (beta, header `managed-agents-2026-04-01`), a session in a cloud sandbox mounts a GitHub repository, and the platform scans it for skills, which are directories holding a `SKILL.md` file. Assume the agent's `read` tool is enabled. Decide which of these files the agent learns about at session start:

- A. `.claude/skills/release-process/SKILL.md`
- B. `.claude/skills/SKILL.md`
- C. `.claude/skills/tools/code-review/SKILL.md`
- D. `skills/code-review/SKILL.md`
- E. `packages/billing/.claude/skills/invoices/SKILL.md`
- F. `.claude/skills/hotfix/SKILL.md`, pushed ten minutes after the session began

**Answers**

Only A is discovered at start. The agent is handed that skill's name, description, and sandbox path, and it reads the `SKILL.md`, with whatever scripts and resources come with it, once a task matches.

B fails because no skill directory wraps the file. C fails because `tools/code-review` is two directory levels, and discovery goes one level deep. D fails because its `skills` directory is not inside `.claude`.

E is a partial case. A `.claude/skills` directory that is not at the repository root, such as this one in a package subdirectory, goes unannounced when the session starts. The skill can still surface later, when the agent reads files under that subtree.

F has a valid path but arrived too late. The scan happens a single time, at the start of the session, and commits pushed afterward are not picked up. A new session is required to load it.

**Follow-up:** does anyone approve A before it loads? The platform applies no review step, which is why only trusted repositories should be mounted.